**I just set up the Telegram plugin for Claude Code, messaged my bot, and got a short code back instead of an answer. What do I do with it?**

That is pairing, the plugin's default handling of a DM from an unknown sender. The bot replied with a 6-character code and dropped your message. To approve the sender, run the pair command with that code from your Claude Code assistant session:

```
/telegram:access pair a4f91c
```

Approval adds the sender to `allowFrom`, the list of users allowed to DM the bot, and sends them a confirmation on Telegram. From then on their messages pass through. If a pending code came from someone you don't want, `/telegram:access deny a4f91c` discards it, and that sender is not notified.